**File store access: one deployment only**

The file store of a self-hosted Claude Managed Agents deployment is the bucket or directory that keeps file contents for the Files API (preview). Grant access to it to that deployment and no other. The risk comes from servers that run on a copy of your database, a staging server for example, because such a server can delete your files.